A turn served by sticky routing has its own signature in a Claude API response. Under the server-side fallback beta, sticky routing means that once a fallback model has answered, later requests in that conversation that set `fallbacks` go straight to that model. Such a response has no `fallback` blocks in `content`. In `usage.iterations` it shows a `fallback_message` entry, and the requested model has no entry at all.